**Is x = 1280 a valid click on a 1280x720 screenshot, and what should my driver do with a bad point?**

It's out of range. The valid test is `0 <= x < width and 0 <= y < height`, so 1279 is the last column. In a driver for the SDK computer toolset (beta, Python and TypeScript), run that check against the screenshot size before you scale the point, and raise `ToolError` when it fails (throw it in TypeScript):

```python
from anthropic.tools import ToolError

width, height = 1280, 720
if not (0 <= x < width and 0 <= y < height):
    raise ToolError(f"[{x}, {y}] is outside the {width}x{height} screenshot")
```

Claude reads the message and can send a corrected call. Don't nudge the point back inside the edges: the driver would then click a spot that Claude didn't choose.